In the Rust SDK for the Claude API, a builder call selects the model for a request:

```rust
let params = MessageCreateParams::builder()
    .model(Model::ClaudeOpus5_6)
    .max_tokens(1000)
    .messages([question])
    .build();
```

Here `question` is a user message created with `MessageParam::user`. Before settling on the argument to `.model(...)`, a developer can check how the Claude models differ in what they are capable of and in what they cost. Those two measures, capability and cost, are the basis of the comparison in the Claude Platform Models overview.